**Q: My team keeps asking whether our designed binders will provoke an immune response. Which parts of that risk can be computed, according to the binder-gauntlet skill, and which can't?**

Anthropic's binder-gauntlet skill for de novo miniprotein binders splits immunogenicity risk in two in its caveat file, `references/honest-limits.md`. The computable component is predicted T-cell epitope content and aggregation. The non-computable components are impurities, route, target biology and pre-existing antibodies. The statement ends by saying that "the decisive assessments are in vitro and clinical." You can tell your team that computation addresses only the epitope and aggregation side of the question, that four named contributors lie outside what can be computed, and that in vitro and clinical assessments are the ones that settle it.